**I assumed a time budget meant writing "you have ten minutes" into the prompt. Where does the Cookbook's agent team get told that?**

No such sentence is ever written. In the Claude Cookbook's Python notebook "Multi-agent teams under latency pressure and budgets", a latency budget adds no prompt text. Every agent in the budget arm sees a short clock line, appended to the newest user message before each Messages API call, and setting `latency_budget_seconds` gives that line a second number:

```python
await run_team(question, latency_budget_seconds=600)
# clock line the agents see: [elapsed 252s / 600s]
```

Here 252 is the team's elapsed time and 600 is the budget, both in seconds. That second number is all the lead or any helper learns about the budget. The notebook defaults to `claude-fable-5-1`, and the approach has not been fully tested on Claude Opus 5 and earlier models.